A kayak rental shop's booking function accepts a date and, optionally, a party of one to four. The developer has been stating these rules in the prompt and checking them by hand afterward.

With strict tool use on the Claude API, the rules go in the tool's `input_schema`, and `"strict": True` makes Claude's input follow them. A date is `{"type": "string", "format": "date"}`, and `enum` limits an integer to listed values. A property can be left out of `required`, as `paddlers` is in this definition for the Python SDK:

```python
tool = {
    "name": "book_kayak",
    "strict": True,
    "input_schema": {
        "type": "object",
        "properties": {
            "rental_date": {"type": "string", "format": "date"},
            "paddlers": {"type": "integer", "enum": [1, 2, 3, 4]},
        },
        "required": ["rental_date"],
        "additionalProperties": False,
    },
}
```

The definition goes in the `tools` list of `client.messages.create`. The input is guaranteed to match when the stop reason is `tool_use`.